A developer of a property-management tool asks an agent for a maintenance summary, checks the draft with her own script and replies "try again" until it looks right. Claude Managed Agents has that loop built in. When a session's job is one checkable deliverable, such as an artifact, a report or a PR, the default kickoff is a `user.define_outcome` event instead of `user.message`. She supplies a rubric, which is her list of criteria. The harness grades each iteration against that rubric, and the agent revises until the work passes. In the Python SDK it looks like this:

```python
client.beta.sessions.events.send(
    session_id=session.id,
    events=[{
        "type": "user.define_outcome",
        "description": "Write a maintenance summary as report.md",
        "rubric": {"type": "text",
                   "content": "- Output is a single report.md in /mnt/session/outputs/"},
    }],
)
```